# Code review: alert rules for a Claude Code orchestrator

The change adds Prometheus rules for a Claude Code self-hosted environment (public beta on Team and Enterprise plans). The team uses on-demand runners, which the orchestrator starts as sessions queue. Its orchestrators run in two namespaces, `ci-east` and `ci-west`. The change also deletes the sample alert `ClaudeOrchestratorDisconnected` as redundant.

```yaml
- alert: ClaudeOrchestratorSessionsWaiting
  expr: |
    max by (namespace) (
      claude_code_self_hosted_orchestrator_pool_pending_sessions
      and on (instance)
      max_over_time(claude_code_self_hosted_orchestrator_connected[2m]) == 1
    ) > 0
  for: 10m
  labels: {severity: warning}
- alert: ClaudeOrchestratorAbsent
  expr: absent(claude_code_self_hosted_orchestrator_connected{namespace="claude-runners"})
  for: 5m
  labels: {severity: critical}
```

**First rule: approved.** The expression and `for: 10m` are correct. This rule is meant for on-demand runners only, and it needs no namespace edit.

**Deleted alert: restore it.** `ClaudeOrchestratorSessionsWaiting` stops firing roughly 2 minutes after a namespace's last orchestrator disconnects, so `ClaudeOrchestratorDisconnected` has to remain loaded.

**Second rule: change the matcher.** `ClaudeOrchestratorAbsent`, also for on-demand runners only, fires after 5 minutes without a scrape of any orchestrator in the named namespace. Replace `claude-runners` with `ci-east`, then add a copy for `ci-west`, since each namespace that runs an orchestrator needs its own. If the targets carry no `namespace` label, drop the matcher, or the alert fires after 5 minutes and never clears.

**Rollout: limit the servers.** A Prometheus server that doesn't scrape the orchestrator must not load `ClaudeOrchestratorAbsent`, because there it also fires after 5 minutes and stays on.

**Summary text: add one.** State that a down orchestrator means no on-demand runner starts and sessions wait, and tell responders to check the orchestrator workload first, then its scrape target if the workload is running.